The analyzer is the part of the `/claude-api hillclimb` loop that reads eval transcripts and proposes changes to the Claude app. By design it fixes the specific cases in front of it, so scores on those cases overstate real improvement. The workflow counters this overfitting by dividing the prompt set and reporting a score from cases the analyzer never read. In the default arrangement, the analyzer reads the train set each round, while the test set is scored but never opened.